**Message to a teammate: you don't have to restart the session for a late file (Claude Managed Agents, Java SDK)**

Hi Priya,

About your ticket on users who remember a second spreadsheet halfway through a conversation: the current code creates a fresh Managed Agents session for that case, and it can keep the open one instead. The beta API lets you attach a file to a running session.

Upload as usual. The builder accepts a `java.nio.file.Path`, and the returned object's `id()` is what the resource will refer to. Then add it:

```java
var file = client.beta().files().upload(FileUploadParams.builder()
    .file(Path.of("data.csv"))
    .build());

var resource = client.beta().sessions().resources().add(session.id(), ResourceAddParams.builder()
    .betaManagedAgentsFileResourceParams(BetaManagedAgentsFileResourceParams.builder()
        .fileId(file.id())
        .build())
    .build());
```

The inner builder here needs nothing beyond `.fileId(file.id())`. You will recognise the class: `BetaManagedAgentsFileResourceParams` from `com.anthropic.models.beta.sessions` is the one we already pass straight to `.addResource(...)` when creating sessions. On an open session the only structural difference is the `ResourceAddParams` wrapper around it, so the import you have can stay.

If you also build the "remove attachment" button, watch the argument order. `resources().add(session.id(), ...)` and `resources().list(session.id())` both start with the session ID, which makes it tempting to write `delete` the same way. It starts with the resource ID, and the session ID moves into the params:

```java
client.beta().sessions().resources().delete(resource.id(), ResourceDeleteParams.builder()
    .sessionId(session.id())
    .build());
```

Keep the `resource` object, or at least its ID, next to the attachment record so that the button has what it needs.